The `customize` skill in IP Legal, a Claude marketplace plugin for intellectual property (IP) work, offers guided customization of the user's IP practice profile. That profile is first written by the plugin's cold-start interview, and `customize` lets the user change one thing in it without re-running the whole interview. Adjustable items named in the listing include risk posture, escalation contacts, portfolio scope and brand protection strategy.